Whether a customer has been marked yet determines how a list update affects them under Enterprise Frontier Safeguards (EFS). Dropping off the list doesn't end eligibility for a customer who qualified at the time the platform first served them with EFS; the exception is Anthropic telling the platform otherwise. An unmarked customer is judged against the current version, which is why the platform checks for and applies the newest eligibility list.